`zoom-meeting-sdk-unreal-engine-6.1.5-full` is the local package that was checked when the Meeting SDK Unreal Guide was validated. The guide, which belongs to the partner-built Zoom plugin for Claude and covers the Unreal Engine wrapper for the Zoom Meeting SDK, lists this package with the Unreal Engine version `UE v5.4.3` and notes that it came with a sample project.